Trials of the Claude API are not offered on a self-serve basis, so a developer cannot start one alone after signing up. The route that exists is for enterprise evaluation: a company assessing the Claude API for enterprise use can contact Anthropic's sales team at claude.com/contact-sales and ask about a trial. New accounts also have no free tier or free credits.